"It's the approved filesystem server, so why won't it load?" a robotics student asked his lab's administrator. He had typed the launch command from memory and left out `-y`.

Claude Code treats this as a different command. When an `allowedMcpServers` list is set, a stdio MCP server, which is a local server started by a command, must match a `serverCommand` entry exactly, with every argument in order. The lab's entry reads:

```json
{ "serverCommand": ["npx", "-y", "@modelcontextprotocol/server-filesystem", "."] }
```

His version, `["npx", "@modelcontextprotocol/server-filesystem", "."]`, does not match, and neither would one with an added `--flag`. Renaming the server would not help, because a `serverName` match counts for a stdio server only when the allowlist has no `serverCommand` entries. He fixes it by copying the approved command exactly. The comparison ignores the server's `env` block.